**Q: What did Claude Fable 5.1 do on J.Crew's Style Advisor?**

Planning was its job. J.Crew's product team used Claude Fable 5.1 to work out how Style Advisor, the AI stylist that launched on JCrew.com on November 12, 2026, should reason like a stylist. Fable 5.1 is Anthropic's model for complex, open-ended work. That planning came first in the build: the product team then made a working prototype with Claude Opus 5.5 in Claude Code. The customer conversations themselves are handled by Claude Sonnet 5.5, which acts as the stylist, and Claude Haiku 5.5, which handles quick, focused tasks.